**We're still deciding which model to use and haven't scaled anything up yet. I figure the Zed and ClickHouse webinar on Claude Sonnet 5 is only meant for teams with big agent deployments?**

It is meant for you too. Anthropic aims "Production-Grade Agents on Claude Sonnet 5: Live with Zed and ClickHouse" at two groups: people choosing between models and people already building agents at scale. The on-demand webinar includes a Q&A with practitioners, namely two builders and an Anthropic team member who work with Claude Sonnet 5 every day. The builders are Neel Chotai, a Backend Engineer at Zed, and Ryadh Dahimene, who works in AI/ML Product at ClickHouse. The Anthropic team member is Musa Mohannad of Applied AI.